**Q: New admin here. How do I make sure only our company's claude.ai organization can sign in to the Claude Desktop app?**

Add `forceLoginOrgUUID` to the Claude Desktop policy, the device policy that IT deploys for the app. It needs Claude Desktop v1.2581.0 or later. On Linux, `/etc/claude-desktop/managed-settings.json` would contain:

```json
{
  "forceLoginOrgUUID": "xxxxxxxx-xxxx-xxxx-xxxx-xxxxxxxxxxxx"
}
```

Swap the placeholder for your claude.ai organization ID, which appears in claude.ai admin settings at https://claude.ai/admin-settings/organization. If you already use Claude Code's `forceLoginOrgUUID` setting, the ID is the same one. Verify it before rollout, because an ID that isn't yours shuts your people out of Claude Desktop unless they also belong to that organization.